Two colleagues compare notes about editing their instruction files mid-session. Lena says she keeps chatting with Claude while the file is open. Omar says his conversation disappears from the screen until he finishes editing. Each thinks the other is mistaken.

Both describe normal behavior of the `/memory` command in Claude Code, which lists CLAUDE.md and other memory files and opens the selected one in the user's editor. The difference is the kind of editor. Lena uses VS Code, and GUI editors like it open the file in a separate window, so the session remains usable while the file is open. Omar uses Vim, and terminal editors like it take over the terminal until he exits. Once he quits Vim, the terminal is free for the session again.